**Q: How do I hand a Cowork task from one device to another? Is there some transfer step?**

With Claude Cowork in the cloud, you just open the same session elsewhere, since sessions are saved to your Claude account. The flow has three parts:

1. Start the task on any surface.
2. Open that session from another surface to check progress, answer Claude's questions, or redirect the work.
3. Pick up the finished output wherever you are.

You might begin at claude.ai, answer a question from the mobile app, and collect the result in Claude Desktop. Web and mobile are available on Pro, Max, Ultra and Team plans (beta on Team), and on Enterprise when an owner enables it. Folders connected on your computer are reachable only while the desktop app is open.